**Path 2 in the zoom-mcp skill: recording-oriented retrieval**

Recording-oriented retrieval is the second path that the zoom-mcp skill, in the partner-built Zoom plugin for Claude, defines for the Zoom MCP server. It applies when the user needs transcript-capable resources, recording playback resources, or a lookup of recordings by user or date range. Its prerequisites are two Zoom scopes:

```text
cloud_recording:read:list_user_recordings
cloud_recording:read:content
```